Matching a trusted Anthropic role pattern is not enough to open a deletion session on the transcripts or review role of a customer-held S3 bucket under Claude Platform's Enterprise Frontier Safeguards (EFS). A call to `sts:AssumeRole` that declares the removal source identity is denied unless the caller is named. On the review role, `anthropic-efs-review-removal` is left open to `anthropic-review-broker-cases` or `anthropic-review-broker-aws`. On the transcripts role, `anthropic-efs-transcripts-removal` is left open to `anthropic-storage-broker-transcripts`. Each trust policy enforces this with a Deny statement called `OnlyNamedRolesMayRemove`.